The OnePay integration for Claude lets users view balances across five OnePay account types, according to its Claude marketplace listing: Banking, Credit Card, Pay Later, Invest, and Crypto. The listing also says that OnePay gives Claude real-time access to the user's data, and it states the reason as letting users review their financial life in one place.